**Q: Something odd: after I changed models in Claude Code, the `/effort` picker offered different levels. I also belong to two roles at work with different limits. Which one am I stuck with?**

Both things follow from how organization effort limits work. Admins on Claude Enterprise plans set a maximum effort level for each custom role, and each cap is tied to a particular model. Moving to another model can put you under a different cap, and since the `/effort` picker hides levels above the cap, the list can change.

As for your two roles: when more than one of your roles grants the same model, Claude Code uses the least restrictive of their caps. If the `maxEffortLevel` managed setting also applies to that model, the lower of that and the role cap wins.